**Must a prefill for Claude end on a closed tag? I've been careful to finish every element.**

No. A prefill, the text you place at the start of Claude's `Assistant` turn, can break off partway through a tag. Take a prompt that requests an XML sales report, with this prefill:

```xml Assistant (prefill)
<report>
    <summary>
        <metric name=
```

On a model that supports prefilling, the reply picks up at the attribute value:

```xml Assistant
"total_revenue">$842,567.00</metric>
```

From there it continues through the remaining metrics and sections to the closing `</report>`.

The technique is unavailable on Claude 4.6 and later models and on Claude Mythos Preview, where the alternatives are system prompt instructions or, if the model supports it, structured outputs.